`managed-agents-2026-04-01` is the Managed Agents beta value that the example requests for the Claude API's Delete Environment endpoint pass in the `anthropic-beta` header. The same requests also set `anthropic-version` to `2026-10-21`. In curl, the pair is written as two header flags:

```bash
-H 'anthropic-version: 2026-10-21' \
-H 'anthropic-beta: managed-agents-2026-04-01'
```